**The Automox plugin for Claude**

Among the plugins in the Claude marketplace is Automox, the official Automox MCP server. MCP, the Model Context Protocol, is the means by which a server offers its capabilities to Claude. This server is packaged as a Claude Desktop Extension, and its job is to connect Claude to a user's Automox environment. With that connection, a person can talk to the Automox console in natural language to manage devices, patches and policies.

The marketplace listing describes the range of work in terms of what a user can ask for. According to the listing, a user can manage devices, check compliance posture and run policies. The same user can prepare for Patch Tuesday, browse the worklet catalog and drive Splashtop remote-control sessions. The listing says these tasks "and more" are done "all by asking."

Three kinds of MCP building blocks sit behind those requests. The largest group is the tools: the server exposes 133 MCP tools, spread across 18 domains. Alongside them are 14 MCP resources and 6 workflow prompts.

Two options adjust how the server runs. One is read-only mode, and the other is modular tool loading. Both are supported through optional configuration, so neither is a required step in using the extension.